**My model accepts mid-conversation system messages. Does that mean all the Claude API's cache-preserving workarounds are available to me?**

Not necessarily, because they aren't gated together. Escape hatches exist for tool changes, system-prompt changes and `effort` changes. Each moves the change out of the top-level request and into a system message inside `messages[]`, after the cached prefix. System-prompt messages need no beta header, while tool changes do. The `effort` hatch, behind `mid-conversation-output-config-2026-07-01`, looks like this:

```
{"role": "system", "content": [], "output_config": {"effort": ...}}
```

It exists on Claude Fable 5.2 and 5.1, Claude Mythos 5.2 and 5.1, Claude Opus 5.6, 5.5 and 5, Claude Sonnet 5.6 and 5.5, and Claude Haiku 5.5 (thinking on only). Claude Opus 4.8 supports the system-prompt hatch but not this one.